The context window in Claude Code is the total amount of text the model can hold in mind at once. It counts your prompts, Claude's replies and any files Claude has read. Once the window fills up, older content is compacted or dropped. The commands `/clear` and `/compact` manage it, and `/context` draws a visualization of what is currently loaded and where the space is being spent.